Anthropic's AI fluency resources for pK-12 teachers consist of AI Fluency courses co-created with Teach For America and a train-the-trainer module co-created with the American Federation of Teachers. Anthropic describes the material as model-agnostic and practical. It covers which classroom tasks AI is suited for and how to use AI responsibly with students in mind.